**Three layers of testing in an autonomous coding agent**

The Long-Horizon Coding Agent Demo, Anthropic's archived AWS re:Invent 2025 project in `anthropics/riv2025-long-horizon-coding-agent-demo`, separates two bodies of code. The *harness* is the system that runs the agent, and the *generated app* is the application the agent writes, called Canopy. Its ONBOARDING.md guide describes the testing as "multi-layered and somewhat unusual" and names three layers.

The first layer belongs to the harness. Playwright smoke tests in `e2e-tests/smoke.spec.ts` verify that the deployed preview URL is reachable. The guide gives this command for them:

```bash
npm test:e2e
```

A separate file, `playwright.config.staging.ts`, points Playwright at the staging CloudFront URL.

The second layer covers the generated app, and the agent writes these tests itself as part of building it. Two mechanisms verify them. Frontend tests run through `playwright-test.cjs`, which saves screenshots and console logs to `screenshots/`. Backend tests run through `backend-verify.cjs`, which shells out to `curl` and `aws` CLI commands and writes a `-result.txt` and a `-console.txt` file to the same directory.

The third layer checks infrastructure defined with the AWS CDK. These tests are also generated by the agent. They are Jest tests in `infrastructure/test/` that run `cdk synth` and check the CloudFormation output.

Location follows authorship. The harness smoke tests live in `e2e-tests/`, while the tests written by the agent go into the generated app on the `agent-runtime` branch and are not committed to the harness repository.